Summaries written during context compaction do not have to come from the model that runs the agent. To cut cost or gain speed, a developer using `tool_runner` in the Anthropic Python SDK (0.74.1+) can hand summarization to another model such as `claude-haiku-4-5`. The Claude Cookbook of November 24, 2025 does this for cost-effective summaries with one extra entry:

```python
compaction_control={"enabled": True, "model": "claude-haiku-4-5"}
```

That entry is the `model` key of `compaction_control`. Although server-side compaction is the recommendation for Opus 4.6, the cookbook lists cheaper summarization as a case where the SDK-based feature is useful.